# Glossary: terms for customer-owned storage in Enterprise Frontier Safeguards

Enterprise Frontier Safeguards (EFS) is in beta. Its customer-owned storage keeps a workspace's Sealed Safety Data in a bucket in your own cloud account. The entries below apply to a Cloud Storage bucket.

**Active.** The Claude Console label for the Admin API status `active`: at least one workspace is set to use the bucket. It can appear before any object has arrived.

**Draining.** The label for `draining`: no workspace uses the bucket now, although at least one did before. Keep the bucket and Anthropic's access to it.

**External Storage.** Anthropic's record of your bucket in the Admin API, distinct from the bucket itself. Its `status.type` matches a label under **Storage destinations** in the Console.

**Failed last check.** What the Console shows when `status.healthy` is `false`. The field applies to the `available` and `active` statuses and says whether the bucket passed its latest check. It can stay `true` after the bucket stops working, so watch for new objects under `slab/`.

**Needs setup.** The label for `pending_configuration`: the bucket is registered but not yet activated.

**Organization folder.** The folder named after your Anthropic organization ID. Safety Case files go there, for example `<organization ID>/review-cases/<id>.json` and `<organization ID>/review-responses/<case_id>.json`.

**Ready.** The label for `available`: the bucket is activated and no workspace uses it.

**Setup file.** The file that an Organization Admin gets from the Claude Console. It doesn't give your own team access to review or respond to Safety Cases. You grant that access yourself in Google Cloud IAM.